Change requests for Claude Enterprise teams at a furniture maker often reach the wrong person. The ticket router guesses from a team's name whether it was made by hand or comes from the company's identity provider.

Group records in the Compliance API state this directly. `GET /v1/compliance/groups`, called with a Compliance Access Key holding `read:compliance_org_data`, returns records like this one:

```json
{
  "id": "rbac_group_01P9qRsTuVwXyZa2BcDeFgHjK",
  "name": "Engineering",
  "description": "Engineering team members",
  "source_type": "scim",
  "roles": ["rbac_role_01N2pQrS8tUvWxYz5AbCdEfGh"],
  "created_at": "2025-06-01T10:00:00Z",
  "updated_at": "2025-06-15T14:30:00Z"
}
```

`source_type` is `direct` for a group created manually through claude.ai, and `scim` for one synced from an external identity provider through SCIM (System for Cross-domain Identity Management). The router can branch on that value. The `roles` array holds the IDs of roles assigned to the group, and they match IDs from List Compliance Roles, where the ticket can pick up each role's `name`.